While debugging a sales team's integration, a junior backend engineer keeps looking for the server's Zoom access token in the event notifications that Zoom sends her. She assumed the token her code uses to call Zoom would also prove that incoming messages are real.

That assumption is wrong, according to the partner-built Zoom plugin in Anthropic's knowledge-work-plugins repository. Its guide "Server-to-Server OAuth With Webhooks" states: "Webhooks do not "use" your S2S token." S2S stands for Server-to-Server, the OAuth token a backend mints to make REST API calls. Webhooks work differently, because Zoom pushes them to your endpoint and they are verified via webhook secrets/signatures.

The guide describes REST API calls and webhook ingestion as separate authentication planes. Her integration therefore needs the S2S token for outgoing REST calls and, separately, secret or signature verification for incoming webhook requests.